`workspace_role` is the Admin API parameter that sets a member's role in a Claude Platform workspace. Its values include `workspace_developer` and `workspace_admin`. Here the Anthropic Python SDK, using Admin API credentials, makes a member a workspace admin:

```python
import anthropic

client = anthropic.Anthropic()

member = client.organization.workspaces.members.update(
    "user_01WxYzAbCdEfGhJkMnPqRsTu",
    workspace_id="wrkspc_01JwQvzr7rXLA5AGx3HKfFUJ",
    workspace_role="workspace_admin",
)
print(member.user_id, member.workspace_role)
```

Both `members.add` and `members.update` return an object with `user_id` and `workspace_role`. The result of `members.remove` has `user_id`.